Three customers in ten minutes have written to a support lead at an online store saying their payment would not go through, and he is unsure whether that amounts to an incident. The fictional card-declines triage reference in Anthropic's `anthropics/oncall-kit` repository, a sample diagnosis guide for a made-up web shop, lists three symptoms that mark a card-decline incident. The first is a decline rate above baseline on the "Payments SLO" dashboard. The second is support reports of "card doesn't work" clustering in time, which matches what he is seeing. The third is a dip in checkout conversion while traffic stays flat. Following that example, he would look at his own store's decline rate against its baseline and at checkout conversion alongside traffic, in addition to the tickets in his queue.